`option.WithMiddleware` and `option.WithHTTPClient` are the Anthropic Go SDK's options for customizing the HTTP layer. The first adds request middleware. The second replaces the default `http.Client` with one that you provide. Both belong to the `option` package. Supplying your own client looks like this:

```go
client := anthropic.NewClient(
	option.WithHTTPClient(&http.Client{}),
)
```